Chainguard, Checkmarx, Cyera, Rubrik, and Tanium were among the new security listings added to Claude Marketplace, as Anthropic announced in the Claude changelog on November 4, 2026. Claude Marketplace is where teams find partner tools and services for Claude. These five partners were named in the security category, one of four areas that gained new agents and products in that update.